Average cost per commit and average cost per added line are two ratios for judging what Claude Code returns on each developer's spend. The first divides total cost by commit count, and the second divides total cost by lines added:

```
avgCostPerCommit = totalCost / commitCount
avgCostPerLine = totalCost / linesAdded
```

The inputs are per-developer sums of `claude_code.cost.usage`, `claude_code.commit.count` and `claude_code.lines_of_code.count{type="added"}`, with `claude_code.pull_request.count` also summed, and developers are identified by `user.account_uuid`. This pseudocode answers the question "What's our ROI on Claude Code per developer?" in Kashyap Coimbatore Murali's Claude Code ROI guide, hosted in Anthropic's claude-code-monitoring-guide repository.